**Terraform says "Instance cannot be destroyed." Can't I just strip `prevent_destroy` out of Anthropic's file and carry on?**

Leave `prevent_destroy` in the file. Changing what the file created can lose data or end Anthropic's access to your bucket. In the Google Cloud customer-owned storage setup for Enterprise Frontier Safeguards (beta), that message is fixed by passing the values you used on the first apply. The same fix covers "organization_id differs from the value that Terraform's state keeps", so keep your original apply command at hand.

There is one exception. If the first apply itself was run with the wrong `organization_id`, change nothing and contact your Anthropic account team.